**Subagent setup in the Claude Agent SDK (Python)**

Subagents, the specialized agents that a main agent delegates to, are enabled in three steps:

1. Add `"Agent"` to `allowed_tools` in `ClaudeAgentOptions`.
2. Tell the main agent how to delegate tasks in its system prompt, or more generally in its CLAUDE.md memory file.
3. Create a markdown file for each subagent in `.claude/agents/`, for example `.claude/agents/financial-analyst.md`.

```python
options = ClaudeAgentOptions(
    model="claude-opus-5-5",
    allowed_tools=["Agent"],
    system_prompt="Delegate financial questions to the financial-analyst subagent. Do not try to answer these questions yourself.",
    cwd="chief_of_staff_agent",
    setting_sources=["project", "local"],
)
```

Subagent files are filesystem settings, so `setting_sources` controls whether they load.